**Q: Some Claude Code errors seem to be about my network or my account, but others seem to be about what I actually sent. Who produces that second kind, the API or Claude Code itself?**

Both can, though the API is the usual origin. Claude Code groups these as request errors, meaning errors that relate to the content of your request. In most cases the request reached the API, the API rejected it, and Claude Code shows you the rejection. A small number are raised locally by Claude Code before it sends anything at all. `Prompt is too long`, which appears when the conversation plus attached files exceeds the model's context window, is one example of a request error.